Speed gains from simultaneous tool calls are only useful if dependent calls still wait their turn. A good prompt for Claude's latest models therefore covers three rules: make every independent call in parallel, run a call sequentially when its parameters come from an earlier call, and never fill in placeholders or guessed parameters. Such prompting can raise an already high unprompted success rate to roughly 100 percent. Anthropic's sample for the Claude API wraps these rules in a `<use_parallel_tool_calls>` block.